**Locating regions in an image with Claude: asking in the right format**

Claude, reached through the Claude API, can find and label parts of an image. It can return a bounding box (a rectangle that encloses an element) or a point for things such as tables, form fields, chart elements and UI components. OCR pipelines, form extraction, chart parsing and UI element location all depend on this, as does any task that acts on one specific region of a picture.

The wording of the request matters. Claude performs best when the prompt explicitly asks for absolute pixel coordinates:

> Return the bounding box of each table as `[x1, y1, x2, y2]` (top-left and bottom-right corners) in pixel coordinates.

A prompt asking for normalized values, such as "Return bounding box coordinates between `0` and `1000`," works poorly. An application that needs normalized numbers should request pixels and do the conversion in its own code.

The numbers use the standard image convention. The origin `(0, 0)` sits in the top-left corner, x grows toward the right, and y grows toward the bottom. In a box written as `[x1, y1, x2, y2]`, the first pair is therefore the corner closest to the origin, and a larger y value means lower in the image.

When a program has to consume the result, prose is awkward to parse. Structured outputs, the feature that lets you define a schema for Claude's response, gives machine-readable JSON instead. A suitable schema is an object holding one `[x1, y1, x2, y2]` array for each detected element.